**Can my company approve or reject what employees send to Claude before the model reads it?**

Yes, if you're a Claude Enterprise organization. The feature is Inference hooks. It routes governed prompts and tool calls to an AI security server, which is an HTTPS service operated by your organization or your security vendor. That server answers allow or deny before Claude acts, and a request it denies never gets to the model. A beta capability lets the same server check details of some uploaded files.

The work usually splits between two groups. Security and compliance teams rely on Inference hooks to enforce data policies inline, while developers write the AI security server that evaluates each incoming request.